The No Cows plugin, according to its listing in the Claude plugin marketplace, covers several parts of the no-cows board: what is next, cards, goals, the Story, Jev's lessons and filing items. Board management is on the list as well. All of this reaches Claude through the no-cows MCP connector.